Some applications never assemble the message history themselves, because another product does it for them. Developers in that position still have something to look into before switching to Claude Opus 5.6, which needs append-only conversations and checks that nothing ahead of a returned thinking block (system prompt, tools, messages) was altered. They should find out whether this prefix check affects them. The advice applies to history managed by a product such as the Claude Agent SDK.